**How Claude Code's login paths treat the two login keys**

Claude Code has two settings that steer authentication. `forceLoginMethod` names a sign-in method, such as `"claudeai"`, `"console"`, or `"gateway"`. `forceLoginOrgUUID` names the Anthropic organization or organizations that logins are tied to. Their effect depends on the path a developer takes.

From v2.1.212, all of the login paths apply `forceLoginMethod`: terminal, VS Code extension, Agent SDK, `claude setup-token`, `/install-github-app`, and gateway sign-in. The terminal's interactive screen, shown by `/login` or during first-run onboarding, treats `claudeai` and `console` as a pre-selection, so neither value is a dependable block there.

The organization key is less uniform. For claude.ai accounts, the terminal, the VS Code extension, and the Agent SDK verify it. The commands `claude setup-token` and `/install-github-app` don't; they enforce only the method and can therefore mint a token in a different organization.

Claude Console logins are steered without being restricted. A single Console organization ID, found at platform.claude.com/settings/organization, is pre-selected on the Console sign-in page. At startup, Claude Code doesn't check which organization a saved Console credential belongs to, and deploying either key leaves existing Console logins in place. The exception is a saved Console API key, which can be blocked on a machine that also requires the gateway sign-in or in a session that selects a cloud provider.

The Claude apps gateway, a self-hosted service that signs developers in with the company's identity provider, is selected by `forceLoginMethod: "gateway"`. It doesn't authenticate against an Anthropic organization, so `forceLoginOrgUUID` doesn't apply, and access is limited in the gateway's identity provider. Both keys should stay out of the settings the gateway serves.